**The Usage page and Claude Tag spend limits**

The Usage page holds the spend limits for Claude Tag, Claude working in Slack on Team and Enterprise plans; the Claude Tag settings page does not. It contains the organization-wide limit for the month, the default limit for channels without their own, and one row per channel showing spend against that channel's limit or the default. A channel whose limit is set to none shows "No spend limit" and no usage bar, because only the organization-wide limit applies to it.